`$block->type === 'text'` is the check to make before reading `$block->text` from a Claude Managed Agents reply in the PHP SDK (beta namespace). The reply comes as an `agent.message` event on the session stream, and its `$event->content` is a list of content blocks, each with its own `type`. Walking that list with the check in place prints the text blocks and passes over any others.

```php
if ($event->type === 'agent.message') {
    array_walk(
        $event->content,
        static fn($block) => $block->type === 'text' ? print($block->text) : null,
    );
}
```